An infrastructure engineer at a recruiting-software company has a ticket that reads "swap the encryption key on our Claude setup." She has already replaced a storage bucket once and wonders whether keys need a wholly different procedure.

The saving step is the same. Her company serves Claude to its customers with Enterprise Frontier Safeguards (EFS), the beta feature that stores retained prompts and responses in the company's own bucket, on Claude Models on Google Cloud (Google managed). To replace an EFS key, she creates another key and saves it the same way that a replacement bucket is saved, a step done after signing in as an admin.

The old key has to stay working until it expires, because Anthropic still needs it for data already stored. All end customers in the project share its key for each region.